The developer of a chemistry homework helper turned on automatic retries with a second Claude model, then deleted the screen that said "I can't help with that." A tester soon hits a question that is still declined, and the app has nothing to display.

The helper uses server-side fallback, a Messages API feature in beta under `server-side-fallback-2026-07-01`. The sequence starts when the app sends a request with the `fallbacks` field. If the requested model declines, the API sends the same request to the fallback model. When that model answers, the app receives the answer along with a `fallback_message` entry in `usage.iterations`.

The fallback model can also decline, and in that case the app receives the last refusal. The developer restores the screen and shows it whenever the response's `stop_reason` is `refusal`.